**`http://[::1]:6274` is just loopback, same as localhost. So it shouldn't matter which one I open the MCP Inspector at, right?**

It matters for the Apps tab, where the MCP Inspector web client renders MCP Apps (tools that carry UI) in a sandboxed iframe. That sandbox is gated by a `frame-ancestors` Content Security Policy (CSP), the rule that says which pages may embed the frame. A bracketed IPv6 literal such as `[::1]` is not a valid CSP host-source, so it can't be named in that policy.

Browse the Inspector at `localhost`, at `127.0.0.1`, at a hostname, or at a LAN IPv4 address, and avoid a bare `http://[::1]:...` URL. For local work, `127.0.0.1` is the address the Inspector binds by default.